**Continue**, on the Claude Platform on AWS Sign-up page in the AWS Console, submits your sign-up after you review the terms and select the agreement checkbox. The terms are Anthropic's End User License Agreement, the AWS Privacy Notice, and the AWS Customer Agreement. A **Sign-up in progress** banner then appears while AWS handles the AWS Marketplace subscription for you. Stay on the page, because the process takes a few minutes and ends in an automatic redirect. When your organization has a private offer from Anthropic, the Console looks it up and prompts you to accept it in AWS Marketplace.